**Q: If a machine is in the plan but sends no output data, Claude for Manufacturing's production report scores it as 0% OEE, right? It made nothing as far as the data shows.**

It doesn't. The daily-production-report skill in Anthropic's Claude for Manufacturing plugin says that an asset in the plan with no output data is unreported, not 0% OEE (overall equipment effectiveness). The skill gives Claude three instructions for such an asset: name it, exclude it from averages, and say that it was excluded. The floor view, a schematic of the plant floor with each machine's figures, follows a matching rule: no data is drawn grey, never as 0%.